**A project is winding down and I'd like Claude out of its repo. What's the removal step for a Claude Tag Bundle, and is it enough?**

Removal is an update: send the list that holds the repository, without it. If the write access list is `["acme-labs/*", "acme/api", "acme/web"]`, this Python call drops `acme/web`:

```python
import anthropic

client = anthropic.Anthropic()

result = client.beta.organization.claude_tag.bundles.repositories.update(
    "capp_011CZkZjLP1cWxj5EtMmdgbq",
    repositories=["acme-labs/*", "acme/api"],
)
```

Sending an empty list removes every entry from that list. The update isn't always enough on its own, so check beforehand for access that the removal leaves, such as access through another Bundle. The Claude Tag API is in beta and available to Claude Enterprise organizations only.